**I run our email campaigns in Customer.io and I've heard Claude can help with both the Journeys side and the actual email writing. Is that right, or is it only one of the two?**

That's right, it covers both. According to its listing in the Claude marketplace, the Customer.io plugin lets you build automations, segments and profiles in Customer.io Journeys, and analyze them as well. The same listing says you can draft emails in Customer.io Design Studio. The plugin reaches Customer.io through the official Customer.io MCP connector, so the Journeys work and the Design Studio drafting both run over that one connection.